A contributor who improves documentation for the Model Context Protocol (MCP), works on the specification or builds the community is on a route to advancement, just as someone who writes code is. All four kinds of work are recognized as leading to higher roles in the project. The guiding principle behind this is called Multiple Growth Pathways, and it belongs to the contributor ladder in SEP-2148, created on 2026-01-15.